From a field office with a congested network, Sofia runs a transcription service for an engineering crew's Zoom briefings. The first attempt to connect sometimes fails, and she wants to know how long the service waits and how often it tries again.

The RTMS (Real-Time Media Streams) bot guide in the partner-built Zoom plugin, from Anthropic's anthropics/knowledge-work-plugins repository, sets three customizable defaults for the initial WebSocket connection:

```javascript
const rtmsConfig = {
    connection_timeout_ms: 10000,
    connection_max_attempts: 5,
    connection_retry_delay_ms: 5000
};
```

The handshake times out after 10 seconds, and the bot makes at most 5 attempts. The delay between attempts is a constant 5 seconds, unlike mid-stream reconnection, which backs off exponentially. Sofia can change these values. The guide suggests increasing `connection_max_attempts` on slow or congested networks, with a recommended range of 3-10.